**Q: Why does Claude Code stop and ask me before it writes to `.zshenv`?**

That prompt was added in Claude Code 2.1.160 as a safeguard. It appears before Claude Code writes to shell startup files, namely `.zshenv`, `.zlogin` and `.bash_login`, and before it writes to `~/.config/git/`. The reason is that writes to these locations could otherwise lead to unintended command execution. The prompt comes ahead of the write, so you see it before the file is changed. Expect the same question for the other two startup files and for the `~/.config/git/` directory.